`_template/README.md` is the template that each entry in the `claude-code/claude-md/` directory of anthropics/claude-code-playground follows. An entry in that directory is a folder holding one real `CLAUDE.md` file that someone on the team uses, together with commentary on it. The same template applies across the GitHub repository's Claude Code setups, including hooks, settings, workflows and mods.